# Code Review: Logging Fallback Turns in Python

This Python helper logs Claude API responses from requests that use server-side fallback, the beta feature (header `server-side-fallback-2026-07-01`) that passes a refused request to another model. `response` is the parsed JSON body.

```python
def used_fallback(response):
    return any(b["type"] == "fallback" for b in response["content"])

def attempt_count(response):
    return len(response["usage"]["iterations"])
```

**Comment 1: `used_fallback` misses sticky routing.** After a fallback model answers, later requests in that conversation that set `fallbacks` are sent directly to it. Those turns contain no `fallback` block, so the function returns `False` even though the requested model never ran. They do have a `fallback_message` entry in `usage.iterations`, and no entry for the requested model. Test for that entry:

```python
def used_fallback(response):
    entries = response["usage"].get("iterations", [])
    return any(e["type"] == "fallback_message" for e in entries)
```

**Comment 2: `attempt_count` overcounts.** A single attempt produces several entries when it runs server tools. Each entry carries `type`, `model`, `input_tokens`, `output_tokens`, `cache_read_input_tokens` and `cache_creation_input_tokens`, so grouping the token counts by `model` gives a more useful log line.

**Comment 3: plan for streaming.** If this logger is extended to streams, the model in `message_start` is not a reliable answer. When the refusal precedes any output, `message_start` names the fallback model. When the refusal arrives partway through, `message_start` has already named the requested model. In that case, take the answering model from `to.model` on the last `fallback` block, or from the `fallback_message` entry in the final `message_delta`.

**Comment 4: label the usage metadata.** On a stream, `usage.service_tier`, `usage.inference_geo` and `usage.speed` are taken from `message_start`. After a mid-stream handover they describe the attempt that opened the stream, and the log should not attribute them to the model that finished it.